In a pottery-studio booking chat, a variable holds the troubleshooting settings for each request to Claude. The Go code declares it, leaves it at its zero value for the greeting message, and fills it in from the second message onward. The greeting request consequently goes out with no such settings at all.

The feature is cache diagnostics, the `Diagnostics` field that the Claude Go SDK expects on every turn when examining prompt caching. A bare `anthropic.DiagnosticsParam{}` sends nothing, so the first turn has to state outright that no earlier message exists. That takes an explicit null from the SDK's `.../v2/packages/param` package:

```go
diag := anthropic.DiagnosticsParam{PreviousMessageID: param.Null[string]()} // first turn

// later turns, where previous is the prior response
diag = anthropic.DiagnosticsParam{PreviousMessageID: anthropic.String(previous.ID)}
```

Initializing the variable with the null form, then sending `Diagnostics: diag`, covers the greeting as well.